**Q: I set a marketplace allowlist, so Claude Code mods can only come from marketplaces I approved. Correct?**

Not yet. A mod is a plugin that runs code inside Claude Code, and with only an allowlist, users can load one from the allowed marketplaces or from any directory with `--plugin-dir`. A mod Claude writes during a session loads only when the allowlist includes `skills-dir`.

Adding `disableSideloadFlags` to managed settings narrows this to the marketplaces you allow. Even then, two paths remain: a plugin synced from claude.ai can still bring in a mod, and so can a skills-directory plugin unless your allowlist leaves out `skills-dir`.